**Quick overview, please: what permission levels exist for keys that call the Claude Enterprise Plugins API, and can I stack them?**

Four scopes control access, and one key can carry several at once:

- `read:plugins` allows every `GET` endpoint, archive downloads included, plus marketplace validation.
- `write:plugins` allows every `POST` and `DELETE` endpoint, marketplace validation among them, and grants no reads.
- `read:org_audit` is read-only and meant for security-audit integrations.
- `read:compliance_org_data` is read-only too, and it opens the `GET` endpoints only while the Compliance API is on.

Those last two scopes never allow a write or marketplace validation. The Plugins API serves Claude Enterprise organizations only. Claude Console organizations and organizations with HIPAA readiness enabled can't use it.